Graphing Calculator is a plugin listed in the Claude marketplace at claude.com/marketplace/plugins/graphing-calculator. According to its listing, a user types a formula and receives the graph of it. The plugin goes beyond drawing the curve, because it also calculates notable points and marks them on the graph. Those points are the zeros, where the formula's value equals zero, the high and low points, and the crossings.